`schema_enforcement_failed` applies to two Claude API features: structured outputs and strict tool use. It is a stop reason that can mark a Claude Sonnet 5.6 response that doesn't match the developer's schema, which is a rare event. Claude Sonnet 5.5 never returns this value. On Amazon Bedrock, the mismatch arrives as an error instead. Code should look at the stop reason and handle failures before it parses JSON or runs a strict tool call.